A freelance bookkeeper takes on a client whose crypto activity fills thousands of spreadsheet rows. Before sorting anything, she wants the scale of the job and a sense of how much is still unlabeled.

The tres-report-analyzer skill from the TRES Finance plugin for Claude Code groups Transaction Ledger, Realized Gains & Losses and Cost Breakdown exports as transaction reports. For any of these, it has Claude look at the total transaction count and date range, the largest transactions by fiat value, and the total realized gains or losses where applicable. It also covers the classification breakdown, meaning how many transactions fall under each type, and any unclassified transactions.

She uploads the client's Transaction Ledger XLSX and asks Claude to summarize it. The count, date range and unclassified items tell her how much work lies ahead.